**A warning about `rm` on a command that has no `rm`**

A shell command can draw a removal warning from Claude Code without containing `rm` at all. This happens when the shell's reading of the command might differ from Claude Code's, leaving an unchecked part where a deletion could hide. In the `auto` and `bypassPermissions` permission modes you may see it as a denial: `This command could not be checked for dangerous rm operations: the shell may read it differently than it was parsed.` In a permission prompt, that check gives a reason such as `Dangerous rm operation not ruled out — the shell may read this command differently than it was parsed`.